**Capturing all of an upgraded project's usage**

Filtering by just one ID can miss part of a project's usage or cost after an upgrade. The classic project, which bundles chats, holds on to its `claude_proj_` ID, and the upgrade adds a project identified by a new `chan_` ID. Reports from the beta Usage and Cost Analytics API on Claude Platform (`analytics-usage-cost-2026-08-24`) can show the project under either ID or both. To cover it fully, give the project filter, `claude_project_ids` (cli: `--claude-project-id`), one entry per ID.